**Before I approve this teardown PR: it removes a vault, a credential, an environment, a skill and a memory store. What's actually gone afterward?**

Possibly all five, because the Anthropic Terraform provider deletes these Claude Managed Agents resources on `terraform destroy`:

- `anthropic_beta_environment`, `anthropic_beta_vault` and `anthropic_beta_vault_credential` are deleted.
- `anthropic_skill` is deleted together with every version of the skill.
- `anthropic_beta_memory_store` is deleted, unless the store is archived.
- `anthropic_beta_memory`, a memory document, would be deleted as well if the PR included one.

So check whether that memory store is archived, and confirm that nobody needs an older version of the skill. Some of the provider's resources have deletion protection, which is on by default. While it's on, destroy stops with an error instead. The `beta_` types call beta APIs.